Approving an action after Claude Code's auto mode classifier has blocked it takes two keys in the terminal. Pressing `r` on the highlighted row approves the action and permits a retry, and pressing `Esc` then closes the dialog and puts the approval into effect. Before pressing `r`, read the command or input displayed under the list for that row. All of this happens on the **Recently blocked** tab, which you reach by running `/permissions` in your session.